One sentence covering the work done, the pull requests reviewed and whatever is blocking progress is enough raw material for a standup update in Anthropic's Engineering plugin. Users who have connected their tools can skip even that sentence: typing the slash command alone is the cue for Claude to collect the activity automatically. These are the two input options offered by `/standup`, a skill in the `anthropics/knowledge-work-plugins` GitHub repository.